Claude Mythos 5.2 charges a premium to write to the prompt cache and a small fraction to read from it. Against base input of $8 per million tokens (MTok):

- 5m cache write: $10 / MTok
- 1h cache write: $16 / MTok
- Cache read: $0.20 / MTok

The read price is 2.5% of base input. That percentage is specific to certain models, so it should not be assumed for every Claude model. Mythos 5.2 is limited to verified organizations.